**Q: `runRenderingContext` came back non-success in my Zoom app. Is there a known cause that isn't a bug in my options?**

One documented cause is the `aomhost` package. In the Zoom Apps SDK Layers API, `runRenderingContext`, the method that starts an `immersive` or `camera` rendering context, returns a non-success result if the `aomhost` package needs to be downloaded. The Layers API reference in the partner-built Zoom plugin for Claude (anthropics/knowledge-work-plugins) lists this under its constraints. The same list holds two other limits worth checking when the view is immersive: only a meeting host can set that context, and a second immersive context fails with an error while one already exists.